**`jsonschema:"required,description=..."` on an input field**

This struct tag does two jobs for the Anthropic Go SDK's beta tool runner. The word `required` marks the field as a mandatory tool argument, and `description=` supplies text explaining it. The tag goes next to the field's `json` tag, inside the same pair of backticks:

```go
type GetWeatherInput struct {
    City string `json:"city" jsonschema:"required,description=The city name"`
}
```

From this struct the SDK generates the tool's schema automatically, with `city` required and described as "The city name".